# cURL and the `ant` CLI side by side: creating one `wag` credential

Both commands below add the same credential to a vault for workload authorization grants (WAG), the by-request Claude Managed Agents beta on the Claude API that lets an agent call an OAuth-protected MCP server under its own identity.

**Over HTTP**, the vault ID sits in the path and the two version headers are written out:

```bash
curl --fail-with-body -sS \
  https://api.anthropic.com/v1/vaults/vlt_011CZkZDLs7fYzm1hXNPeRjv/credentials \
  -H "Authorization: Bearer $(ant auth print-credentials --access-token)" \
  -H "anthropic-version: 2026-10-21" \
  -H "anthropic-beta: managed-agents-2026-04-01" \
  -H "content-type: application/json" \
  -d '{
    "display_name": "Tickets",
    "auth": {
      "type": "wag",
      "mcp_server_url": "https://mcp.example.com/mcp",
      "scope": "tickets:read"
    }
  }'
```

**With the CLI**, the vault ID, name and `auth` object are flags:

```bash
ant beta:vaults:credentials create \
  --vault-id vlt_011CZkZDLs7fYzm1hXNPeRjv \
  --display-name Tickets \
  --auth '{type: wag, mcp_server_url: "https://mcp.example.com/mcp", scope: "tickets:read"}'
```

The CLI has one hazard of its own. Certain `ant` releases discard `scope` without any warning when it arrives on standard input, so `auth` belongs in the `--auth` flag. A lost `scope` is not a quick edit either: `mcp_server_url`, `scope` and `aud_tenant` are immutable, and changing any of them means replacing the credential. Read the MCP server's documentation beforehand to learn which of the two optional fields, `scope` and `aud_tenant`, to set.

Authentication rules are the same for both routes. CLI sign-in, Workload Identity Federation and a Developer API key are supported, and Admin API keys are not. The cURL example fills the `Authorization` header with a CLI sign-in token, but any supported credential works there. The caller also needs permission to create vaults and credentials in the workspace where the agents run. That comes with the `developer` organization role in the Default Workspace and with the Workspace Developer role in other workspaces.